Constraints are the part of a Claude prompt that say what the reply must stick to or leave out. For a dental booking app built on Claude Platform, they settle questions like "Should it name the treatment? Should it give advice?" Constraints are phrased as instructions, and any whose purpose Claude couldn't guess should come with a reason. They are one of three parts of a clear, direct prompt; the other two are context and output format.